**Q: HubSpot example in the Zoom plugin's form assistant guide: it logs the co-browsing session as an activity on the contact, yes?**

A: Yes. The Form Completion Assistant use case in the partner-built Zoom plugin for Claude records a co-browsing session (an agent guiding a customer through a form live) by calling `hubspot.contacts.createActivity` with the contact's ID:

```javascript
// Create activity for form assistance
await hubspot.contacts.createActivity(contactId, {
  type: "cobrowse_assistance",
  timestamp: Date.now(),
  properties: {
    form_type: "loan_application",
    duration: sessionDuration,
    completed: formCompleted
  }
});
```

The activity has the type `"cobrowse_assistance"` and a timestamp taken from `Date.now()`. Its three properties are `form_type`, `duration` and `completed`. In the example, `form_type` is `"loan_application"`, matching the loan form used throughout that guide, while the other two come from the variables `sessionDuration` and `formCompleted`.